**Change request: editing the fallback list of a C# streaming app**

*Proposal.* The app uses `BetaRefusalFallbackHandler`, the Claude C# SDK's client-side refusal fallback (beta), which retries refused messages on listed entries. The list would shrink from three entries to one, and a reporting script with no middleware would start replaying stored conversations. The proposed entry is:

```json
{"model": "claude-opus-5-5", "thinking": {"type": "adaptive"}}
```

*Risk 1: existing states.* A `BetaFallbackState` tracks the entry that took over by its position, exposed as `Index`. Using such a state with a shorter list raises an error. Mitigation: don't carry states or saved `Index` values from the three-entry list into the new release. Start from `BetaFallbackState.Create()`.

*Risk 2: the `thinking` field.* It won't apply here. When streaming, C# takes only `model` and `speed` from an entry, as do TypeScript, Java, and Ruby. Python, Go, and PHP would apply the entire entry. Mitigation: put `{"type": "adaptive"}` in `thinking` on the request, since each retry starts from the original request.

*Risk 3: the reporting script.* Stored responses still contain `fallback` blocks, which mark model handovers. The app can store them unchanged because the handler removes them before sending. A client without the middleware sends them as they are, and the API then needs a `server-side-fallback` beta. Mitigation: add that beta to the script, or give its client the middleware.

*Not a risk: other history cleanup in the app.* In a turn with a `fallback` block, the C# handler, like the Go and Java middleware, discards what precedes the last such block: thinking blocks, `connector_text`, every `tool_use`, and each `server_tool_use` without a result. The script gets none of that cleanup.